The on-call developer for a wine-pairing service is paged: an agent limited to 50 cents shows a cost of 50 cents and has just made another model request. It looks as though the limit was ignored.

Rounding can explain this. In Claude Managed Agents (beta, header `managed-agents-2026-04-01`), a session budget is enforced against the exact, unrounded list cost, the session's running total at public list rates. The `list_cost` figure on the session and its events is rounded to the nearest whole cent, so it can read up to half a cent above or below the exact amount. A session at 49.6 cents reports `"50"` while it is still under a `max_list_cost` of `"50"`, and its next request is admitted.

The pager rule should not infer a pause by comparing the two numbers. The session-level `stop_reason` of `budget_reached` is what indicates that the session paused at its cap.